A founder running a business-plan generator on Claude wants to forecast API spending. His app now shows only a few brief status lines while Claude reasons, so his spreadsheet counts the tokens in those lines as the whole cost of thinking.

That estimate uses the wrong quantity. The lines are thinking titles, a beta Messages API feature that a streamed request turns on with `thinking.display` set to `"titles"` and the header `thinking-display-titles-2026-12-01`. Titles are status lines about the reasoning, not the reasoning itself. With `display: "titles"`, the bill covers the full thinking tokens, however little text the titles contain.

The forecast should be built on the full thinking token count for each request. Anthropic's thinking pricing guidance shows how to measure those tokens.